Two clients that edit the same Claude Managed Agents agent on Amazon Bedrock can overwrite each other's changes. To guard against this, a client reads the agent's version number from a create or retrieve response and sends it back with the update, which then fails if the server's current version is different. The field for this in the beta Update Agent request (`POST /anthropic/v1/agents/{agent_id}`) is `version`, and its smallest valid value is 1. A request with no `version`, or with `"version": null`, skips the check and updates the agent regardless.